**Q: I've used a few multi-agent frameworks. In Claude Managed Agents, a sub-agent is its own special kind of object, separate from a normal agent, isn't it?**

It isn't, according to Anthropic's Research Desk workshop (anthropics/cwc-workshops). The workshop's lesson reads: "Sub-agents are agents; the coordinator just lists them." A sub-agent is another agent that appears on the roster of its coordinator, the agent that delegates to it.

The exercise for this is `TODO(workshop-3)` in `src/lib/provision.ts`, part of Act 2. There you define the filing analyst agent and give it two things: a multiagent coordinator roster and an attached skill. The roster holds the two specialists (a financials extractor and a risk analyst) plus `{ type: "self" }`. The attached skill is the edgartools skill, the desk's manual for pulling SEC data.